**Aren't system instructions limited to the System property?**

*As far as I know, the Claude Messages API takes system text in one place, the top-level `System` field, and `Messages` is user and assistant only. So a later instruction means rewriting `System`. Is that right for C#?*

No. The Anthropic C# SDK lets you add a system message inside the conversation. Put a `SystemMessageParam` in the `Messages` list and send the same `System` value as before. On the beta path, the type is `BetaSystemMessageParam`.

```csharp
messages.Add(new UserMessageParam { Content = "Now review the calling code." });
messages.Add(new SystemMessageParam { Content = "From now on, include type annotations." });

var second = await client.Messages.Create(new MessageCreateParams
{
    Model = "claude-opus-5-6", MaxTokens = 1024, System = "You are a code reviewer.", Messages = messages,
});
```

It belongs right after a user message, either as the last entry or followed by an assistant turn.